**Passing a large amount of content to another Claude Code session**

When Claude needs to hand bulky content to another Claude Code session on the same machine and it won't fit in one cross-session message, have Claude write it to a file the recipient can read and send only the path. A summary also works, as does breaking the material into several shorter messages. Any of these gets past the refusal that Claude Code issues for a serialized message over 1,048,576 characters, which reads `Message too large for cross-session delivery`. Repeating the original send doesn't help.